**Reducing the input cost of fetched web pages on the Claude API**

Web pages carry boilerplate alongside the content that a task actually needs, and any of it that lands in the model's context counts as input tokens. An application on the Claude API that fetches pages can lower this cost by stopping the boilerplate before it reaches the context. The feature that does so is dynamic filtering, which belongs to the web fetch tool. It follows the broader rule for input tokens: give the model what the task requires.